A data engineer writes a job that loads conversation text from traces into a warehouse. He reuses his parser for Anthropic content blocks, and it fails on the message attributes of the spans.

The message attributes on Claude API and Anthropic SDK OpenTelemetry spans use a different format. They are JSON strings in the message format of the OpenTelemetry GenAI semantic conventions, so his job has to decode the string and then read message parts. The mapping is one to one: each Anthropic content block becomes one message part. It holds for the Messages API and for Claude Managed Agents message events such as `agent.message`. The simplest case keeps its name, since a `text` block becomes a `text` part. Other block types are renamed; for example, `tool_use` becomes `tool_call`.